**Exact header value for Claude conversation threads?**

*Need the string. Also, is it for the first call only?*

The required beta header is `message-threads-2026-08-12`. Message threads are a beta feature of the Claude Messages API, and a request that uses them carries two additions: that header and the `thread` parameter in the body. This applies to the first call and to the later ones. The first call creates the thread and sends the full conversation, `system` and `tools`, plus:

```json
"thread": {"type": "create"}
```

Each later call sends only the new messages, leaves out `system` and `tools`, and points at the previous response `id`:

```json
"thread": {"type": "continue", "previous_message_id": "<previous id>"}
```

Both kinds of request use `message-threads-2026-08-12`.